`include_archived` is an optional boolean query parameter on the Claude API's List Federation Rules endpoint, `GET /v1/organizations/federation_rules`. It defaults to false, so archived federation rules are left out of the results. Passing `include_archived=true` adds them. In the call below, the variable must hold an `org:admin` OAuth access token, as Admin API keys are not accepted.

```bash
curl "https://api.anthropic.com/v1/organizations/federation_rules?include_archived=true" \
    -H 'anthropic-version: 2026-10-21' \
    -H "Authorization: Bearer $ANTHROPIC_API_KEY"
```